**The `Result` base type and unknown fields like `ttlMs`**

The `Result` base type in the Model Context Protocol (MCP) lets result objects carry additional properties through this signature:

```
[key: string]: unknown
```

SEP-2549 (created 2026-04-09, Final) relies on it for backward compatibility. The proposal adds `ttlMs`, a freshness period in milliseconds, to results such as `tools/list` and `resources/read`, and existing clients that do not understand the field will ignore it. SEP-2549 is kept as a historical record of the accepted design, and the current MCP specification defines the authoritative requirements.